**Welcome note to a developer joining a Ruby project that uses Claude**

Hi Priyanka,

Here is what you need for your first morning on the recipe-suggestion app.

We talk to the Claude API through Anthropic's Ruby SDK. Install it with `gem install anthropic`, then confirm that your machine works with this script:

```ruby
require "anthropic"

client = Anthropic::Client.new

message = client.messages.create(
  model: :"claude-opus-5-6",
  max_tokens: 16000,
  messages: [
    { role: "user", content: "Suggest a dinner that uses leeks." }
  ]
)

message.content.each do |block|
  puts block.text if block.type == :text
end
```

Three arguments do the work: a model given as a Symbol (Claude Opus 5.6 here), a `max_tokens:` limit, and an array of `role`/`content` hashes.

You asked whether we could use the Agent SDK for the pantry feature. Ruby doesn't have it yet. The gem does include a tool runner at `client.beta.messages.tool_runner()`. It is a beta feature, so keep that status in mind when you sketch the design.

One warning, since you work in Claude Code and will probably sign in with `ant auth login`. Through at least gem 2.22.0 that sign-in is never renewed by the gem, and `ant models list` is the command that renews it after a 401. Who runs the command matters. If Claude Code runs it while the Bash sandbox is on, the fresh token can't be saved, and you might have to sign in all over again. Type `! ant models list` at the prompt yourself. Should that fail, type `! ant auth login` the same way.

See you Monday,
Tobias